An `agent_with_overrides` session in Claude Managed Agents (beta) runs with replaced settings while the agent resource stays unmodified and gains no new version. This Python call swaps the model for one session:

```python
session = client.beta.sessions.create(
    agent={
        "type": "agent_with_overrides",
        "id": agent.id,
        "model": "claude-opus-5-6",
    },
    environment_id=environment_id,
)
```

The response's `agent` object reflects the post-override configuration, including the replacement model. Its `id` and `version` still identify the base agent, so the session can be traced back to it.